After AI has generated a piece of teaching material, an educator can evaluate it against what the students need and then refine it. Claude Academy's "AI Fluency for educators" course teaches a method for that evaluation and refinement. Named after two of the four Ds in the AI Fluency Framework, the method is the Description-Discernment loop.